**Q: If we enable 30-day retention on a Workspace to try things out, can we go back to zero retention later? Any catches?**

Usually you can. In a zero data retention organization on the Claude API, an Admin, Owner, or Primary Owner turns retention off again from the Claude Console's **Data retention** page (platform.claude.com/settings/privacy). Two catches apply:

- If the Workspace uses customer-managed encryption keys, retention can't be turned off.
- If a program on the Workspace requires retention, turning retention off removes that program.

Keep in mind too that Covered Models such as Claude Fable 5.1 require 30-day retention unless Anthropic has expressly authorized them under zero data retention for your organization. Without that authorization, requests to them from a Workspace with retention off return an error.